**Q: I kicked off `/code-review ultra` on my personal account, then logged Claude Code into my work account. I figure that killed the review, right?**

Not necessarily. An ultrareview, Claude Code's research-preview code review that runs as a cloud session, may still finish under the account that started it, even though Claude now tells you the session wasn't found. If the review is still running, you can re-attach it: sign back in as the account that launched it, then resume the conversation.

```bash
claude --resume
```

Re-attaching this way applies while the review is in progress, and a review typically takes 5 to 15 minutes, so switch back promptly.